An operations lead at a game studio pulled his organization's Claude API keys and found the list shorter than expected. The administrative keys he remembered were nowhere in it, and he wondered whether someone had removed them.

The List API Keys endpoint of the Claude API, `GET /v1/organizations/api_keys`, lists Admin API keys only if the request asks for them, so their absence from an unfiltered list does not show that they are gone. The way to ask for keys of a particular type is `key_types[]`, an optional array query parameter that filters by the type of API key. It accepts four values: `"legacy_admin"`, `"legacy_workspace"`, `"service_account"` and `"user"`.

The same filter helps with narrower questions. Passing `service_account` in `key_types[]` limits the list to keys of that type, and passing `user` limits it to user keys.